**What goes in the URL and headers when listing a service account's workspaces?**

There is one path parameter. In `GET /v1/organizations/service_accounts/{service_account_id}/workspaces`, the Claude API's beta List Workspaces For Service Account endpoint, you replace `service_account_id` with the ID of the service account, which is a string. Two headers are optional: `anthropic-version`, a string such as `2026-10-21`, and `anthropic-beta`, an array of `AnthropicBeta` values. Authentication is separate from those two and is required: an OAuth access token with the `org:admin` scope, passed as `Authorization: Bearer`. An Admin API key will not work in its place.